The AI Visibility - Automations.app plugin, offered in the Claude marketplace on claude.com, is instruction-only according to its listing. The listing names three things that the plugin does not have: a built-in network client, telemetry, and a live integration. What it does contain is described as 14 evidence-based skills for studying visibility in sampled answers across AI assistants.